AfterShip Post-Purchase is a plugin in the Claude marketplace, listed under the tagline "Track shipments and returns with AfterShip context." A user connects their AfterShip data to Claude and then handles shipment and returns operations by chatting. The listing describes this as making those operations "as easy as having a conversation," and it covers both looking up information and acting on it with the user's confirmation.